Writers at a greeting-card publisher received an automated ticket telling them to "fix the problem found in your content: scan_did_not_finish." They searched their verse-drafting plugin for an hour and found no such problem. The ticket script copies one field without looking at its neighbors.

That field, `reason`, has two meanings in the `content_scan` object of Claude Platform's Plugins API. On a content scan that is `completed` with `fail`, it gives the main concern. When `status` is `errored`, it says why the scan errored, and it is not a concern that the scan found. An `errored` object also has no `assessment`.

The script should read `status` before it acts on `reason`. An `errored` status then goes to whoever handles releases, with a remedy chosen by the reason, such as a new scan for `scan_did_not_finish`.